**`anthropic-verify`: the verify role's working permissions**

`anthropic-verify` is the policy attached to the verify role in the Enterprise Frontier Safeguards (EFS) Terraform file that sets up a customer-held Amazon S3 bucket for Claude Platform. The role serves "Test setup" and later checks. Under `verify/*` and `safeguards-data/verify/*` it can put objects, get objects and their versions, delete objects and their versions, and list versions. It can also read the bucket configuration.

```hcl
{
  Sid    = "ProbeUnderVerifyPrefix"
  Effect = "Allow"
  Action = [
    "s3:PutObject",
    "s3:GetObject",
    "s3:GetObjectVersion",
    "s3:DeleteObject",
    "s3:DeleteObjectVersion",
  ]
  Resource = ["${local.bucket_arn}/verify/*", "${local.bucket_arn}/safeguards-data/verify/*"]
},
```